# Runbook: managing a queue of session IDs for the Claude Compliance API

This runbook is for a scheduled job that fetches session transcripts. The Compliance API has two session types. Local sessions run on users' machines and have `clls_` IDs; remote sessions run in the cloud and have `cse_` IDs. Find the response the job received and apply the matching step.

**400 Bad Request on a session ID.** Inspect the ID's form. A malformed identifier is rejected with 400 where a well-formed but unknown one would get 404. Local endpoints require a well-formed `clls_` ID and the remote messages endpoint a well-formed `cse_` ID. Repair the entry before resending.

**404, `Local session not found.`** Compare the ID with the output of `GET /v1/compliance/apps/sessions/local`. Once a session has dropped off that list, its content has passed retention or it is otherwise outside the organizations your key can read. The transcript is out of reach, so take the ID off the queue.

**404, `Remote session not found.`** Look up the ID and its `status` in `GET /v1/compliance/apps/sessions/remote`. Leave a `pending` session queued and fetch it after the status changes. If it no longer shows in the list, it was deleted and its transcript cannot be retrieved.

**404, `Local sessions are not available.` on every local call, the list included.** Remove nothing. Keep all queued local session IDs and let the next scheduled run try again.

**Escalation.** Should `Local sessions are not available.` persist, contact your Anthropic representative and include the value of the `request-id` response header from a failing call.